The Zoom plugin is a partner-built Claude plugin in the anthropics/knowledge-work-plugins GitHub repository, meant for planning, building and debugging Zoom integrations. Its contact-center skill includes an Android troubleshooting guide, titled "Android Common Issues", for the Zoom Contact Center Android SDK. Five problems appear in it, each paired with a cause and a fix: the SDK working inconsistently across screens, `NoClassDefFoundError` or viewBinding errors, the video or chat UI not opening, events not firing, and a rejoin link that opens the browser but not the app.